**A `404` when denying a Connector Request**

A `404` from `POST /v1/organizations/connector_requests/{directory_connector_id}/deny` can come from a correct path sent without the required beta header. The Claude API answers such a request just as it would for an endpoint that did not exist. Deny Connector Request, the call that denies every member waiting on a directory connector, needs `anthropic-beta: ce-connectors-2026-09-16` on each request. It is part of the Connectors API, a beta for Claude Enterprise organizations only, which Claude Platform (Claude Console) organizations and organizations with HIPAA readiness enabled cannot use.